During a live esports tournament, the organizer's developer wants to watch Claude usage by stage of the event, minute by minute on finals day and hour by hour over the weekend.

The Usage and Cost Analytics API supports both when grouping by project or project tag, within tight limits. This reporting is in beta under the header `analytics-usage-cost-2026-08-24`. A `time_bucket_width` of `1m` allows a range of up to 6 hours, and `1h` allows up to 3 days. Each permits at most 1 project tag in `group_by[]`:

```
group_by[]=tags.claude_project[stage]
```

Because the request sets `time_bucket_width`, it also needs `ending_at`.

Adding `model`, or any other dimension, isn't supported at either width. `cost_type` and `token_type` don't count as another dimension, so they don't trigger that restriction. A request that breaks a limit returns a `400` error.